The Anthropic Terraform provider's `deletion_protection` blocks both destroying and replacing a resource that has it enabled. The provider is in beta. Protection is on by default, and the operation keeps failing until a separate apply has turned it off. Coverage is partial: some resource types don't have the setting at all, and those are unprotected. When running Terraform for someone else, show them the plan and get their agreement before disabling protection, applying or destroying.